**How to build and publish a portfolio site with Claude, without writing code**

Claude Academy estimates about 15 minutes for this personal project, and no step asks you to write code.

1. **Gather your professional record.** Collect your resume as a PDF, a PDF describing 3-5 of your best projects in detail, and any further achievements you want shown. Upload them to the conversation with Claude.

2. **Write the request.** Include three things. Tell Claude to build from the resume and project files you uploaded. Describe the look you want, for instance "sophisticated and editorial," without generic layouts, AI-looking gradients or too much symmetry. Say that you also need help deploying, and ask for exact steps that assume no coding knowledge.

3. **Look at the result.** Claude returns the complete page as an HTML artifact, a finished piece of web code that any browser can open. It holds your professional information, a showcase of your projects, and styling matched to your preferences.

4. **Ask for changes.** If a color is wrong, the projects are in the wrong order or some text needs rewording, tell Claude what should be different.

5. **Go live through Netlify.** With your Netlify connector, which lets Claude connect to Netlify, Claude can take the artifact's code and deploy it as a website. A prompt like this covers the job:

```text
Using the code from my portfolio artifact, I want to create a real site.
Use my Netlify connector to create a new site project and deploy this as
a live website. Give me the URL once it's live, and explain how I can
update the site later if I want to make changes.
```